**Are the agent's file edits tracked for rewinding automatically?**

*I'm letting a Python Agent SDK agent edit my project, and I figured change tracking was on from the start so that I could roll back later.*

It's off by default. File checkpointing, which tracks file changes so they can be rewound, is controlled by the `enable_file_checkpointing` field of `ClaudeAgentOptions`. That field is a `bool` with a default of `False`, so you need to set it to `True` in the options that you pass to the session.

```python
from claude_agent_sdk import ClaudeAgentOptions

options = ClaudeAgentOptions(
    enable_file_checkpointing=True,
    permission_mode="acceptEdits",
)
```